A regional charity is opening a new branch. Sofia, its IT volunteer, wants to gather the branch staff into one set in Zoom, put the branch head in charge of it, and keep membership current as people come and go.

The Groups tag of the Zoom Users API covers this, according to the Zoom plugin's reference in Anthropic's knowledge-work-plugins repository. Groups are listed with GET and created with POST at `/groups`, and one group is read, updated or deleted with GET, PATCH or DELETE on `/groups/{groupId}`. Admins are listed and added with GET and POST at `/groups/{groupId}/admins` and removed with DELETE `/groups/{groupId}/admins/{userId}`. Members are listed and added at `/groups/{groupId}/members`, then updated with PATCH or deleted with DELETE at `/groups/{groupId}/members/{memberId}`. GET `/groups/{groupId}/channels` lists channels. Sofia would create the group, then POST the admin and the members.